Support engineer Amara reads logs from an internal Model Context Protocol (MCP) setup and keeps finding requests that were dropped midway with no explanation. She has been asking colleagues in chat whether they stopped the job themselves.

The MCP 2026-07-28 specification offers a place for that explanation. When a client cancels a request with a `notifications/cancelled` notification, its params object, `CancelledNotificationParams`, can carry a `reason` string that describes why the request was cancelled. The text MAY be written to a log or shown to the user, which suits Amara's need. She asks the client's developers to fill it in:

```json
{
  "requestId": "123",
  "reason": "User requested cancellation"
}
```

Since `reason` is optional, some cancellations can still arrive without it, and logging or displaying it is permitted rather than required.